**Q: I've never written a command for a Claude Code plugin. What does one look like in Anthropic's enterprise-devops example?**

Look at `commands/ci/build.md` in the advanced example of the plugin-structure skill (plugin-dev plugin, anthropics/claude-plugins-official). It opens with YAML frontmatter, a metadata block between `---` lines:

```markdown
---
name: build
description: Trigger and monitor CI build pipeline
---
```

A Markdown body follows with a four-step process. Validation checks prerequisites such as branch status and uncommitted changes. Trigger starts the build through the github-actions MCP server by calling `tools.github_actions_trigger_workflow` with `workflow: 'build.yml'` and `ref: currentBranch`. Monitor tracks progress with real-time logs, test results and failure alerts. Report summarizes build status, test coverage, performance metrics and deploy readiness.